**Checking a launch against promises to customers**

A launch can break something a company has already promised. Such promises sit in Terms of Service, service level agreements, marketing materials, public documentation and signed customer contracts, and enterprise master services agreements with custom terms deserve the closest look. If a release is an internal tool, an infra change or otherwise invisible to users, there is no customer-facing change and this check is skipped automatically. In the launch review framework of Anthropic's Product Counsel plugin (product-legal), the check is category 1, contractual commitments.